Before a private equity firm contacts a founder, it can check whether someone at the firm already knows the company. Anthropic's workflow gives Claude four actions for this: look in the user's Gmail for earlier correspondence, look in Slack for internal mentions or discussions, ask whether the user or their team has had prior contact, and flag any existing relationships, prior passes or known context. These actions make up the CRM Check step of the deal-sourcing skill in anthropics/financial-services.